`/legal-clinic:ramp`, `/legal-clinic:semester-handoff` and `/legal-clinic:supervisor-review-queue` are commands in the legal-clinic plugin of Claude for Legal, Anthropic's repository of legal agents, skills and connectors. The ramp command onboards students for the semester and includes practice exercises. The semester-handoff command writes case handoff memos at the end of the semester. The supervisor-review-queue command is the professor's review queue, and it applies if the clinic has formal supervision.